Claude Code can deny a tool call without a verdict from the auto mode classifier, and its OpenTelemetry data marks such a denial with the value `"no_verdict"` or `"unavailable"`. The attribute holding that value is also present when the classifier allowed or blocked the call. Setting `OTEL_LOG_TOOL_DETAILS=1` adds `classifier_category` to these records. A detection rule for all of these cases selects `tool_decision` events that have the `classifier_verdict` attribute.